**The connect token is the file an added host doesn't copy**

A connect token on a Docker Compose host added to a Claude Enterprise MCP tunnel is specific to that host. Ask an Owner or Primary Owner for one named for the host, and store it in `data/connect-token`:

```bash
(
  sudo -v && printf 'Connect token: ' && read -rs TOKEN; echo
  [ -n "$TOKEN" ] && printf %s "$TOKEN" |
    sudo install -m 0400 -o 65532 -g 65532 /dev/stdin data/connect-token &&
    sudo ls -l data/connect-token
)
```

By contrast, `docker-compose.yaml`, `config/`, `data/tls.crt` and `data/tls.key` are copied from the first host, the one set up first.